A neuroscience researcher on a pharmaceutical company's early discovery team, Annika, is exploring new treatment angles for Alzheimer's disease. She needs to know which proteins have the strongest evidence of association with the disease and what kinds of evidence stand behind each one.

Claude's Open Targets connector, which gives access to the Open Targets Platform, handles this kind of target discovery. With it connected, Annika can ask:

```
What are the top five targets associated with Alzheimer disease?
```

The Platform provides a list of targets ranked by overall association score, plus a breakdown of the evidence across multiple data types. The ranking shows her which targets lead, and the breakdown shows what supports them. From there she can ask Claude further questions about the targets and the evidence, for instance to prioritize the candidates further.